**Q: We're on Claude Enterprise. Does that mean we automatically qualify for smart reports?**

Not necessarily. Smart reports, which show how an organization uses Claude, are offered on Claude Enterprise plans, but some configurations are excluded. They aren't available to an organization that uses any of these:

- customer-managed encryption keys (CMEK)
- a HIPAA configuration
- a hybrid deployment

There is one more exception, specific to Claude Code: for Claude Enterprise organizations that use zero data retention, smart reports are unavailable for Claude Code. The Enterprise plan is therefore the starting requirement, and you should check your organization's setup against these exclusions before counting on the feature.